Ingrid pays for Claude Max with her personal card, but her consultancy's accountant wants the bills made out to the company. So far she has been writing the company name in the margin of each printout.

Claude's billing settings can do this properly. On invoices for Claude Pro, Max, or Ultra plans purchased on the web, the name and address come from the payment method as it stood when the invoice was issued. That is why Ingrid's own name appears. To show another name, such as a company name, she goes to Settings > Billing (claude.ai/settings/billing), adds or updates her payment method, and checks "Use a different name on invoices".

The new name appears on future invoices only. Invoices already issued keep her personal name, because Anthropic can't edit or reissue them.